**Pending confirmations and alternative routes in Managed Agents**

Async tools in Claude Managed Agents (beta, header `managed-agents-2026-04-01`) let the agent call its tools from scripts and keep working while a call waits for your confirmation. One thing it can do in that time is reach the waiting call's goal in another way. Holding a call keeps that particular call from starting, but the agent may achieve the same outcome by a different route before you answer. Plan for this when you protect a risky step.